Two pieces of an agent on the Claude API exist before any user message arrives: the system prompt and the tool schema that describes the tools it can call. This content is fixed, so it has a size of its own apart from the conversation. The Claude Cookbook's "Cost Optimization on the Claude API" guide groups the two pieces under one term and calls them the agent's "prefix."